**Troubleshooting the Common Room roi-attribution skill**

These problems can arise when Claude follows the roi-attribution skill of the Common Room plugin, which ties rep activity to Salesforce outcomes.

**The call errors with "applies only to repAction metrics".** Two shapes of `commonroom_query_analytics` call have been mixed. A per-rep count such as `metrics: ["recordsAddedToSep"]` takes neither a `repMetrics` nor a `sepDestinations` filter. Those filters go with `metrics: ["actions"]` or `["records"]`, the shape for action counts and rows, where `sepDestinations` is optional.

**The question names no rep or team.** Every analytics call still needs `personaIds` or `memberIds` in `filters`. For the whole workspace, the ids to use are those of `Persona` objects with a null `parentId`.

**The period is longer than a year.** One year is the maximum window. Its `start` and `end` carry the user's UTC offset, and `timeZone` is sent as well.

**The catalog response is too large to work with.** Only a few values are needed from `commonroom_get_catalog`: the `objectTypeId` (`cot_…`) for Opportunity, for Account and for an "Opportunity Contact Role" junction if one exists. Event and Task objects are noted as possible meetings.

**No Opportunity object appears.** Salesforce opportunities aren't mapped, and the skill stops there.

**Field values seem to be missing.** A field requested in `properties` as `cf_…` is returned under `customFields.cf_…`. The ids come from listing `CustomField` objects by `entityType`, for the Opportunity's stage, amount, type, created and close dates and the Account's domain or website.

**There is no created-date field.** The timing of "sourced" deals can't be verified, and Claude says so.